# Worked Example: Changing an Agent's Description on Google Cloud (Anthropic Managed)

A developer runs a Managed Agents agent through Google Cloud (Anthropic managed) and wants its description to read "updated". A retrieve response showed the agent at version 1. The tool for the job is Update Agent, the beta endpoint whose ordinary path is `/v1/agents/{agent_id}`.

**Building the address.** The URL is assembled from left to right:

- the host, `https://claude.googleapis.com`
- the project, `/v1/projects/$ANTHROPIC_GOOGLE_CLOUD_PROJECT`
- the location, `/locations/global`
- the workspace, `/workspaces/$ANTHROPIC_GOOGLE_CLOUD_WORKSPACE_ID`
- the segment `/invoke`
- the normal API path, `/v1/agents/$AGENT_ID`

The segment `/v1` therefore occurs twice, at the start of the Google Cloud prefix and again after `/invoke`. The path carries the workspace ID, and the request sends no `anthropic-workspace-id` header.

**Choosing the credential.** The bearer token is a Google application-default access token rather than an Anthropic API key. The developer lets the shell fetch it inline by running `gcloud auth application-default print-access-token` inside the `Authorization` header.

**Sending it.**

```bash
curl https://claude.googleapis.com/v1/projects/$ANTHROPIC_GOOGLE_CLOUD_PROJECT/locations/global/workspaces/$ANTHROPIC_GOOGLE_CLOUD_WORKSPACE_ID/invoke/v1/agents/$AGENT_ID \
    -H 'Content-Type: application/json' \
    -H 'anthropic-version: 2026-10-21' \
    -H 'anthropic-beta: managed-agents-2026-04-01' \
    -H "Authorization: Bearer $(gcloud auth application-default print-access-token)" \
    -d '{"description": "updated", "version": 1}'
```

Including `"version": 1` guards against concurrent overwrites: the request fails if the server's current version of the agent is no longer 1. The endpoint returns a `BetaManagedAgentsAgent` object describing the agent.